In code review at an event-ticketing platform, a colleague suggests giving the billing server full administrative rights over the Claude organization, so that it can register venues, look up whether they are connected, and disconnect those that leave.

None of that needs administrative rights. In Linked billing, the Claude Platform beta where customers pay through their own Claude organization, the back end calls the Claude API as the operator service account, the non-human account that bills linked customers. It authenticates through a federation rule, whose default scope is `workspace:developer`. The back end needs that scope for exactly the three jobs on the list: creating user profiles, checking whether customers are linked, and unlinking them.

So the team keeps `workspace:developer` when creating the rule and leaves out `org:admin`. That second scope covers the whole Admin API and shouldn't be added.